# Forum answer: "The hello tool works. How do I expose my real server?"

> I finished the MCP tunnels quickstart on Claude Platform (research preview) and Claude called the sample `hello` tool. My own MCP server is an inventory service listening on port 8000. What do I change?

Three changes cover it, all in the deployment directory you already have.

First, put the server where the proxy can find it. You have two options: declare it as another service in `docker-compose.yaml`, or run it separately on the same Docker network.

Second, give it a route, which is a named entry in the proxy's configuration that points at a server address. Assuming the service is called `inventory-mcp`, the `routes` block in `config/mcp-proxy.yaml` becomes:

```yaml
routes:
  echo: http://hello-mcp:9000
  inventory: http://inventory-mcp:8000
```

Third, restart the proxy after editing that file:

```bash
docker compose restart mcp-proxy
```

Choose the route name with care, because you will type it again in the Claude Console. The **Subdomain** field for a tunneled MCP server corresponds to a route name. You saw this with the sample: the `echo` route went with **Subdomain** `echo` and **Path** `mcp`, which together form `https://echo.<your-tunnel-domain>/mcp`. For the entry above, the **Subdomain** is `inventory`.

One caution if the inventory service is headed for real use: the quickstart stack is meant for local testing. On Kubernetes, deploy with Helm, which manages credentials automatically. On a single machine, use the hardened Docker Compose deployment, which supports running with programmatic access or without it.